`schedule.cron.upcoming_runs_at` lists the timestamps of a deployment's upcoming cron occurrences, but a run may not begin exactly at the listed moment. According to the documentation for the `anthropic_beta_deployment` data source in the Anthropic Terraform provider, each fire of the schedule is offset by a small per-schedule jitter. A run therefore actually starts at or shortly after its listed time.